A fashion content producer has one photo of a bracelet and one of a model, and wants a short vertical clip of the model wearing it.

`quickdesign video generate` in the QuickDesign CLI (`@quickdesign/cli`) takes `--provider` with one of `sora2`, `kling`, `seedance` or `ugc`, plus `--prompt`. Options include `--image` or `--reference-image`, `--audio`, `--duration`, `--aspect-ratio`, `--resolution`, `--wait` and `-o`. Passing one or more `--reference-image` flags activates Seedance 2.0 reference-to-video (r2v), which fits his two photos:

```bash
quickdesign video generate --provider seedance \
  --reference-image https://cdn.example.com/bracelet.jpg \
  --reference-image https://cdn.example.com/model.jpg \
  --prompt "@Image2 wearing @Image1, slow catwalk" \
  --aspect-ratio 9:16 --duration 5 --wait -o ./catwalk.mp4
```

Here `--wait` polls the job and `-o` saves the file. Had he chosen the `ugc` provider, he would have needed both `--image` and `--audio`, since UGC requires the two together.